By the time a finished task disappears from the live list, a host built on the Claude Agent SDK for TypeScript has already been sent that task's `task_updated` and `task_notification` messages. No comparable promise covers other moments: whether the list update comes before or after a `task_started` message, for example, is not specified. The list update in question is `background_tasks_changed` (`SDKBackgroundTasksChangedMessage`), which needs Claude Code v2.1.203 or newer.